**Worked example: correcting a shift in Gusto**

An owner using Anthropic's small-business plugin says that an employee's shift was logged with the wrong end time. The plugin's connector notes determine each call that Claude should make.

The first call is `list_time_records` with the period's start and end dates. The `source` field is read before anything else, because `native` gives `shifts`, `third_party` gives `timesheets`, and `none` gives neither. A company with both kinds gets only third-party records back. Suppose the answer here is `native`.

Next comes `record_time`. It requires `company_uuid`, `company_member_uuid`, `shift_started_at`, `shift_ended_at` and `timezone`. The member id is taken from `list_time_records` and is not an employee uuid. Both times are ISO8601, in the past, with an explicit UTC offset, and the timezone is an IANA name.

Because this is a correction, `on_existing` is set to `update` and a `shift_id` is passed. The default is `add`, which would make the hours land twice. On native tracking, `shift_id` is the shift's id under `shifts`, and an `update` also requires `job_uuid`. Had the source been third-party, the id would be the timesheet's top-level id, since the nested entry id is refused.

The native response carries no resulting hours, so the write is confirmed by reading `list_time_records` again.

Two variations change the call. An `add` on native tracking for a worker with several jobs refuses with `ambiguous_job` until one job is chosen. For a contractor, `job_uuid` is omitted, and clock times come back null unless an admin entered them. A contractor's re-read that shows the hours with blank clock times is a success, and the entry should not be written again.